**Flat and tiered pricing: a study of one growing document set**

Claude models treat long prompts in one of two ways. This passage follows a research notebook whose prompt grows as papers are added.

**Flat pricing.** Claude 4.6 and later models, with the exception of Claude Haiku 5.5, include the full 1M token context window at standard pricing, and so does Claude Mythos Preview. Length does not change the per-token rate: 900k tokens and 9k tokens are billed at the same price per token. On Claude Sonnet 5.6, base input costs $2 per million tokens, so a 7,000-token prompt costs $0.014 and a 700,000-token prompt costs $1.40. Discounts hold at their standard rates throughout the window. The 700,000-token prompt costs $0.70 through the Batch API at $1 per million tokens. If 600,000 of its tokens are cache hits in a standard request, that portion costs $0.06 at the Sonnet 5.6 rate of $0.10 per million.

**Tiered pricing.** Claude Haiku 5.5 has one set of prices for prompts up to 100,000 tokens and a higher set for longer prompts. Consider three requests from the notebook:

| Request | Prompt tokens | Read from cache | Haiku 5.5 prices |
| --- | --- | --- | --- |
| A | 45,000 | 0 | Lower |
| B | 100,000 | 45,000 | Lower |
| C | 130,000 | 100,000 | Higher |

Request C adds only 30,000 tokens that are not cache hits, yet it pays the higher prices, because cache reads and cache writes are part of prompt length. Requests A and B are unaffected by C. Haiku 5.5 prices each request on its own, and earlier requests are not repriced.